Keeping secret material out of the token response is a required check for any backend that follows the Zoom plugin's Video SDK Token Contract Test Spec, a file in Anthropic's knowledge-work-plugins repository. A separate required check covers where the signing credentials come from. The backend reads them from server config, and the pair it signs Video SDK tokens with is `ZOOM_VIDEO_SDK_KEY` plus `ZOOM_VIDEO_SDK_SECRET`.